MCP (Model Context Protocol) tool descriptions and MCP server instructions were capped at 2KB in Claude Code 2.1.84, released on March 26, 2026. The cap covered both kinds of text. Its stated purpose was to prevent MCP servers generated from OpenAPI definitions from bloating the context in Claude Code.